**I have custom commands named both `ship` and `steward`. Is there one switch in Claude Code that disables both built-in versions?**

Yes, in Claude Code v2.1.331 or later. The `CLAUDE_CODE_DISABLE_SHIP` environment variable turns off the built-in `/ship` and the built-in `/steward` together, even though its name mentions only one of them. Set it through an `env` entry in your user settings file or a project's `.claude/settings.json`:

```json
{
  "env": {
    "CLAUDE_CODE_DISABLE_SHIP": "1"
  }
}
```

Remove any `skillOverrides` entry that turns off your own commands, such as `"ship": "off"`, and then restart Claude Code. You can confirm that your commands loaded by typing `/` at the Claude Code prompt.